New data locations, new processing categories, obligations at odds with the privacy policy, and unlisted subprocessors are the discrepancies flagged after a data processing agreement (DPA) review is signed or approved. The subprocessor flag applies where the policy names its subprocessors. To find these issues, each review is read for added subprocessors, agreed data locations, covered processing purposes, and obligations to data subjects arising from the DPA terms. The policy-monitor skill of the privacy-legal plugin, in Anthropic's claude-for-legal repository, does this during its sweep.